**The `betas` argument of `anthropic_beta_agent`**

`betas` is an optional list of strings on the `anthropic_beta_agent` resource of the Anthropic Terraform provider. Its values are sent in the `anthropic-beta` request header. They are added to two other sources of header values: `managed-agents-2026-04-01`, which is always sent, and the `betas` configured on the provider. An edit that touches nothing but this list updates the resource in place.